`permissions.blockWritesOutsideWorkingDirectories` is a Claude Code setting that limits where three file tools can write. Once it is set, Write, Edit, and NotebookEdit refuse any path outside the working directories, so those three tools stay inside the project. Its reach ends there: shell commands, MCP tools, and hooks aren't covered by the setting.

```
permissions.blockWritesOutsideWorkingDirectories
```